**Adding a tool to my one-word sentiment labeler made it feel slower. Am I imagining that?**

Probably not. Every tool call in the Claude API adds at least one extra round trip. For a client-executed tool, Claude asks for the call, your application runs it and reports back in a new request, and only then does Claude continue. That cost is paid no matter how little the tool does.

When the task is lightweight and the response is trivial, the overhead can exceed the work itself. Skip the tool in cases where tool-calling latency would dominate the response. The extra trip is worth paying for when the task needs something Claude can't do from text alone, such as fetching fresh data, performing an action, or returning a guaranteed JSON shape.